An issuer URL setting that accepts only Okta domains, or that rejects URLs containing a path, is too narrow for a Claude connector. Administrators of each customer workspace (the customer's tenant) should be free to register whichever issuer URL is theirs, and such URLs may have a path. Okta is the provider that works today, but the guidance is to design for any provider when accepting identity provider-issued assertions in Enterprise Managed Auth, offered on Claude Team and Enterprise plans.